Fine-tuning Claude on legal summaries is not a one-time process, and handling it as one is a mistake to avoid. The technique trains Claude on a custom dataset and is currently available only through Amazon Bedrock. While Claude goes on producing summaries, you can add fresh examples of the cases where it underperformed and refine it further. Repeated over time, this continuous feedback loop produces a model highly specialized for your legal summarization tasks.